**Q: What does a typical Claude Code project look like inside LG CNS's Build Center? I'm curious about team size and how the work gets handed from step to step.**

The Build Center, LG CNS's technology delivery organization, typically runs a project in pods of five to seven people: a Solution Owner, an Architect, Engineers and DevOps.

Planning comes first. The team presents the project's objective and intent to Claude and asks it to propose an approach. After the direction is set, the work is decomposed into small, clearly scoped tasks defined in YAML. Handoffs go through the local file system: each stage's output is stored as files and passed to the next stage, a practice known as context chaining.